Capturing raw audio and video with the Zoom Video SDK for Linux calls for directories to hold the output, one for each kind of media, positioned relative to where the app's binary sits. The runtime setup steps in the partner-built Zoom plugin's Linux guide create them under `bin/output`, naming one `audio` and the other `video`:

```bash
mkdir -p bin/output/audio bin/output/video
```